Priya, an engineering lead, finished the guided setup in Claude last week. She has since realized that her team depends on one more service she never linked, and she is curious what role bundles exist beyond the one she installed.

Claude Cowork covers both needs. To link the extra service, she opens Customize in the sidebar, where more connectors can be added; connectors are what tie Cowork to the services it reads from. To see other bundles, she browses all plugins in Cowork. A plugin packages the skills, connectors, and slash commands for a role. The setup she ran with `/setup-claude` installed one plugin matched to her role and connected its tools, and these two places let her extend that starting point.